**Q: I'm on Claude Pro and was told to turn on "Code execution and file creation" to get skills, but I can't find anything with that name. Was it removed?**

It wasn't removed, but it may have a different label for you. On an individual Free, Pro, Max, or Ultra plan, open Settings > Capabilities. The setting is called "Code execution and file creation," or "Create and edit files" in the updated Settings layout. Make sure it is enabled, because skills, which give Claude specialized knowledge and workflows, require code execution.

The skills themselves are managed in a different place. Go to Customize > Skills to enable example skills or upload your own, and toggle individual skills on or off as needed.